During a company offsite, Hannah from internal communications wants Claude silent in the announcements channel on Slack, and possibly in every channel for an afternoon. Her Enterprise organization's Owner is travelling, but Hannah's custom role includes the **Claude Tag Admin** permission, which lets her administer Claude Tag (Claude in Slack) without the Owner role.

As a Claude Tag admin she has two kinds of switch:

* **One workspace or channel:** its **Enable Claude Tag** switch turns Claude on or off there.
* **Every channel:** the **Respond in all channels** switch on the **Slack** page turns Claude on or off across channels.

She turns off **Enable Claude Tag** for the announcements channel and can turn it back on later. The similarly named **Enable Claude Tag in Slack** switch is a different control. It is Owner-only, so her permission doesn't let her change it.